**Cowork, Claude in Chrome, Max plan: any of these under Access Transparency?**

None of the three. Access Transparency, the Compliance API record of human access to your data by Anthropic personnel, excludes two product groups. The first is Claude for Enterprise and Claude Apps, which takes in Cowork and Claude in Chrome along with Claude for Work and claude.ai Enterprise seats. The second is the Claude consumer products: the Free, Pro, Max and Ultra plans. What the feature does cover is prompt and response content sent through the Claude Messages API or Claude Code sessions, within its eligibility limits and exclusions.